**What would I actually use a dropdown for in a Zoom Team Chat bot?**

The dropdown selects example in the team-chat skill of the partner-built Zoom plugin, kept in the anthropics/knowledge-work-plugins GitHub repository, names three uses for dropdowns with Zoom's Chatbot API. A dropdown can let someone pick a channel, select a user, or choose one item from a fixed list. The plugin is a Claude plugin for planning, building and debugging Zoom integrations, and this example sits at `partner-built/zoom-plugin/skills/team-chat/examples/dropdown-selects.md`. If your bot needs a person to name a channel, a colleague or one of a set of predefined options, those cases match the uses that the example lists.